During a demo of her floor-plan viewer, Nadia notices a label beside it in Claude that suggests it hasn't been checked. Her manager asks whether the server is failing.

It isn't a fault report. Nadia's viewer is an MCP App served by an MCP (Model Context Protocol) server, which she added to Claude by URL as a custom connector. While a custom connector's MCP App is open, Claude can mark the connector **Unverified**, and the mark can appear in the conversation, in the side panel, and in full screen. It means that Anthropic hasn't verified the connector, not that something is wrong with the server. People who install the connector from a listing in the Connectors directory don't see the **Unverified** mark. Nadia has nothing to debug because of it and can tell her manager that it comes with testing as a custom connector.